**Q: Which display mode strings are valid in the MCP Apps SDK? I want the panel next to the chat in Claude, so is it `sidebar`?**

There is no `sidebar` value. The MCP Apps SDK defines three display modes: `inline`, `fullscreen`, and `pip`.

For the side panel, the value you want is `fullscreen`. On the web and in Claude Desktop, Claude reports `inline` for a view in the conversation and `fullscreen` both for a view in the side panel and for one that fills the chat area. Being defined by the SDK doesn't mean that Claude offers a mode: Claude lists `inline` and `fullscreen` in `hostContext.availableDisplayModes`, or only `inline` where views can't leave the conversation. Using an undefined value like `sidebar` produces an invalid params error.